A company that trains office staff to spot scam emails uses Claude Fable 5.2 (`claude-fable-5-2`) to draft lesson material. Occasionally a request is declined, and the developer's stopgap is a loop that resends the identical request to the identical model three times before showing the course author a blank box.

When the decline is a classifier refusal, Anthropic points Claude Fable 5.2 developers to a different pattern: handle the refusal, then retry on another Claude model. That retry on a second model is called fallback.

In the training product, this means replacing the resend loop with a step that recognizes the refusal and passes the request to a different Claude model the developer has chosen. The Refusals and fallback page in the Claude Platform documentation, at `https://platform.claude.com/docs/en/build-with-claude/refusals-and-fallback`, covers handling the refusal and making the retry.